**I gave Claude a job in Slack a minute ago and the thread is just sitting there. Did it freeze?**

Most likely it is busy. When Claude Tag (Claude working in your Slack workspace) picks up a task, a working indicator shows at the bottom of the thread. A quiet thread under that indicator means Claude is working and is not stuck, and a long task can take a minute or more before the first reply arrives. For a multi-step task you also get a checklist in the thread, which Claude updates as it goes, so you can follow progress there. The results come as a reply in the same thread.